Serval, the Claude-powered service management platform on Claude Marketplace, handles password resets, MFA resets, and access requests in chat. Its listing presents this under the line "Resolve requests where employees work" and says these requests are handled without a human in the queue. The chat tools the listing names for Serval's help desk agent are Slack and Microsoft Teams.